**A teammate says that if a model group doesn't show up for a workspace in the Rate Limits API, that workspace can send as much as it likes. True?**

No. The default response of `/v1/organizations/workspaces/{workspace_id}/rate_limits` lists overrides only, and whatever it omits is inherited from the organization. That rule works at two levels:

- When a whole rate limit group is absent from `data`, the workspace has no override for it, and the organization-level limits for that group apply.
- When a group is present but one limiter type, such as `output_tokens_per_minute`, is absent from its `limits[]`, the workspace takes the organization's value for that limiter.

An absent group therefore signals "use the organization's limits", never "unlimited". The organization's values are available from `/v1/organizations/rate_limits`.